**No logs, no tickets. How do I get decent synthetic eval inputs for my Claude app?**

Begin with real material, even a small amount. Collect three to five real examples from the developer who knows the app, plus one sentence on what makes a case hard in this domain. Then synthesize variations of those examples instead of inventing cases from the system prompt alone.

Suppose the app classifies support messages, and the developer says the hard ones raise two issues at once. The generated cases should vary the supplied messages with that difficulty in mind. The system prompt, tool descriptions, docs and tests still help you exercise the flow. Synthesis remains the lowest-fidelity input source, and without real anchors the resulting eval comes out simplistic.